**My plugin includes an agent. Will it run in a regular Claude chat like the rest of the plugin?**

In chat, you can use three of a plugin's components: its skills, its commands, and its connectors. Agents, which Claude delegates parts of a task to, run in Cowork and Claude Code. Those two run a plugin's agents in addition to the components that chat supports. If the agent is the part of the plugin you need, do the work in Cowork or Claude Code. A plugin saved to your Claude account loads in your Cowork tasks, and Claude Code picks it up when you sign in with the same account.